A team runs a recipe-suggestion app built on an official OpenAI SDK and wants to know whether Claude writes better substitutions for missing ingredients. Rewriting the client code just to run a comparison seems wasteful.

Anthropic's OpenAI SDK compatibility layer fits this job. It lets an official OpenAI SDK send requests to the Claude API after a few code changes: a new base URL, a Developer API key from the Claude Console, and a Claude model name. The team can run its existing prompts against Claude and compare the answers side by side.

The layer is primarily intended for testing and comparing model capabilities. For most use cases it is not considered a long-term or production-ready solution. If the comparison favors Claude, the team should plan the production version of the recipe app around the native Claude API.